The `traces/` folder in each variant directory of an eval hill-climbing loop stores full transcripts of a Claude-powered app's eval runs. Files are named `<id>_rep<k>.json`, from the case id and the rep (repeat run) number, giving one file per rep. Every case gets trace files, train and test alike. Access is narrower than storage: the analyzer, which reads transcripts and proposes the next change, is handed the traces of train cases only.